`ToolUseBlockParam` from `anthropic.types` represents a tool call when an assistant turn is written out with the Anthropic Python SDK for the Claude Messages API. It takes `type="tool_use"`, an `id`, the tool's `name` and the `input` arguments. In a replayed search conversation, the next user message carries the `tool_result` with the search results, and its `tool_use_id` repeats this `id` exactly.

```python
from anthropic.types import ToolUseBlockParam

assistant_turn = {
    "role": "assistant",
    "content": [
        ToolUseBlockParam(
            type="tool_use",
            id="toolu_01A09q90qw90lq917835lq9",
            name="search_knowledge_base",
            input={"query": "Acme Dashboard pricing plans"},
        )
    ],
}
# next message: tool_result with tool_use_id="toolu_01A09q90qw90lq917835lq9"
```